A fabricated verbatim quote is blocked at the database level in Contract Reasoning, the contracts skill of Anthropic's Claude for Healthcare plugin (experimental). Exact citations are checked against `documents.content` at the moment of insert, with `judged` citations as a narrow, model-attested exception. The triggers behind this check, along with the database's tables and views, are defined in `schema.sql`, located in the plugin's `servers/documents/` directory.